Each night, a data analyst at a consulting firm pulls meeting lists into a spreadsheet. The totals come up short, and on busy nights the job dies halfway with errors from the server.

The pagination and rate limit step of the Zoom plugin's REST API runbook, a partner-built file in Anthropic's knowledge-work-plugins repository, speaks to both problems. For results that arrive in pages, it says to handle `next_page_token` where applicable, so she should check whether her job does.

For the errors, the runbook gives a minimal retry policy:

- On 429 or transient 5xx responses, use exponential backoff with jitter, meaning waits that grow between attempts with some randomness added.
- Respect retry headers when they are provided.
- Put high-volume endpoints behind queue or batch workers.

Her nightly bulk pull is a candidate for that last rule.